An app with a news screen and a data-analysis screen may want Claude to search the web in the first and execute code in the second. Both are server tools, which Anthropic's infrastructure runs. The beta Claude for Foundation Models Swift package configures them per model and not per session, since the session type belongs to Apple. Each tool set gets its own `ClaudeLanguageModel`, with its own `serverTools:` value:

```swift
let newsModel = ClaudeLanguageModel(name: .sonnet5, auth: auth, serverTools: [.webSearch(maxUses: 5)])
let analysisModel = ClaudeLanguageModel(name: .sonnet5, auth: auth, serverTools: [.codeExecution])
```